An engineering manager is deciding how much time his team should put into the Model Context Protocol (MCP), and he wants to know who looks after the project today. So far he has been guessing from the names that appear most often in GitHub comment threads.

There is a direct answer. The current maintainers of the MCP project are listed in `MAINTAINERS.md`, a file in the specification repository, `modelcontextprotocol/modelcontextprotocol`. He can read it at https://github.com/modelcontextprotocol/modelcontextprotocol/blob/main/MAINTAINERS.md.

That list tells him who the maintainers are, and neighboring questions are answered elsewhere. The project's Governance document covers who decides what, and the Contributor Ladder is for people seeking a bigger role. If he wants the people running one area of protocol work, each working group's or interest group's page names its leads.